**`block.type`: reading content after a thinking migration**

`block.type` identifies each content block in a Messages API response, and code should rely on it after moving from extended thinking to adaptive thinking. On Claude Opus 4.6 and Claude Sonnet 4.6, extended thinking puts thinking at the start of each assistant turn, while adaptive thinking occurs when the request calls for it. A response may therefore hold no thinking block at all. This Python loop prints the answer in both cases:

```python
for block in response.content:
    if block.type == "text":
        print(block.text)
```

Any code that expects a thinking block in every response has to be updated.